An office manager named Joel wants Claude switched off in the company's social channel on Slack. Later he is asked where the company-wide switch is, and he can't find one with the same name.

The setting is Enable Claude Tag, which turns Claude on or off in a scope, meaning a channel, a workspace, or the whole organization. For the social channel, Joel uses that channel's page on the **Channels** tab under **Claude's access** at `claude.ai/admin-settings/claude-tag`.

The label differs at the organization level. On the **Slack** page, which covers the whole organization, the switch reads **Respond in all channels** or **Respond in channels**. Most controls in these settings need the Owner role or, on the Enterprise plan, the **Claude Tag Admin** permission.